A furniture marketplace's listing assistant on Claude Fable 5.2 downloads each product photo from the seller's site again on every turn and re-encodes it before sending. The pictures look the same, but the bytes differ between requests and the model keeps losing earlier reasoning. The developer also hopes that sending references instead of image data will make photos cheaper.

Preserved thinking on Claude Fable 5.2 checks each `thinking` block against the messages that came before it, so drifting content can invalidate later blocks. The Files API fits this symptom: referring to the content by `file_id` is meant for material whose bytes would otherwise drift between turns, such as a re-fetched URL or a re-encoded upload.

The second hope does not hold. A `file_id` does not reduce the tokens an image costs, so the Files API is not an image cap. Downscaling photos before they are first sent addresses the cost.